GitHub Pages and similar static hosts give developers no control over response headers, yet a Zoom Meeting SDK Web app on them can still get SharedArrayBuffer, JavaScript's shared-memory API. Anthropic's knowledge-work-plugins Zoom plugin describes a service worker approach whose costs are a slight overhead and a need for service worker support. The developer puts a script file in the root directory and adds `<script src="coi-serviceworker.js"></script>` ahead of all other scripts. That file comes from coi-serviceworker, at github.com/gzuidhof/coi-serviceworker.